# Choosing a permission mode in Claude Cowork

Three modes decide when Claude Cowork asks before taking an action such as using a connector. You can switch at any time from the mode selector in the chat box.

**Pick "Manually approve" (Manual) to see each request yourself.** This mode was formerly called "Ask before acting." Claude pauses, and you choose Allow or Deny. Connector tools set to "Needs approval" or "Always ask" prompt you, "Always allow" tools are approved, and "Blocked" tools are denied. Manual is the mode that lets you approve every "Needs approval" action personally.

**Pick "Automatically approve" (Auto) for fewer interruptions with a safety review.** Actions are reviewed before they happen, except connector tools set to "Always allow," and the check can miss risky actions. Auto covers all your existing connectors, plugins, the built-in browser, Claude in Chrome, and some Cowork actions like fetching websites.

**Pick "Skip all approvals" (Skip) only when you completely trust every action, connector, file, and app involved.** Its former name was "Act without asking." Claude doesn't pause, and nothing checks its actions automatically, so it lacks the review that Auto adds. "Always allow" and "Needs approval" tools are approved, while "Blocked" tools are still denied. Claude is built to ask before each use of an "Always ask" tool even in Skip, although a scheduled task may finish without that tool. The "Always ask" setting is rolling out gradually.

**When consequences are real.** No mode replaces your judgment. If a task involves money, messages sent as you, or important files, stay close and review what Claude does, or consider switching back to "Manually approve."